`bedrock-mantle` identifies a version of Claude in Amazon Bedrock in which AWS operates the stack. It is the recommended choice for a team that needs AWS as the sole data processor. On Bedrock, AWS is the processor, Anthropic does not retain inference inputs or outputs, and Anthropic's Zero Data Retention program does not apply. Claude Platform on AWS differs: Anthropic operates it and acts as data processor for inference inputs and outputs. One rule spans both platforms, namely the data retention requirement for Covered Models, a group that includes Claude Opus 5.6.